Zoom AI Services Scribe, as described by the `scribe` skill in the partner-built Zoom plugin (repository anthropics/knowledge-work-plugins), transcribes uploaded or stored media into text. Two of the skill's scenarios sit at different scales. In the first, a user uploads one recording and the clip is transcribed on demand. In the second, call archives stored in S3 are transcribed as a batch. The skill's workflow advises fast mode for one short file and batch mode for stored archives or large sets.